**The Two Outputs of the report-builder Skill**

Anthropic's small-business plugin, kept in the anthropics/knowledge-work-plugins GitHub repository, includes a skill called report-builder. Its output template tells Claude to produce two artifacts on every run, in a set order: a chat summary, and then an XLSX (spreadsheet) workbook. The template ranks them plainly: "The summary is the product. The workbook is the appendix."

The chat summary has a fixed shape. A heading gives the report name and the period. One sentence beneath it states the single most important thing the report says. Bolded metrics come next, each with its value and its delta, meaning the change against a comparison figure. A "What stands out" section lists findings, and a "Worth a look" section holds anything that needs a decision, along with a suggested next step. The last line names the tabs in the attached workbook.

A metric keeps its line even when its data could not be pulled. The template forbids dropping one silently, since an owner reads a missing row as a data problem and goes hunting for it. Claude is to write "n/a" with the reason, then repeat every unavailable source once at the bottom in a line beginning "Not available this run".

The workbook's tab order is fixed because owners open the first tab and often stop there. That first tab, Summary, repeats the chat summary's metrics as a clean table with comparisons. One tab per metric group follows, such as sales by location, AR (accounts receivable) aging or labor detail. A Raw data tab comes last.